Librarians use a Go reference chatbot built on Claude Fable 5.2. It runs on a platform other than the Claude API or Claude Models on Google Cloud (Anthropic managed), the only two where server-side refusal fallbacks are documented. The developer hand-wrote a wrapper that resends declined questions to a second model, and it tracks nothing per chat.

The Anthropic Go SDK ships a replacement in `lib/betafallback`: the client-side refusal fallback middleware. Register it as an option in the form `option.WithMiddleware(betafallback.BetaRefusalFallbackMiddleware(...))`, where the dots stand for the middleware's arguments. State is kept per conversation and supplied like this:

```go
betafallback.WithBetaFallbackState(&betafallback.BetaFallbackState{})
```

Each librarian's chat gets its own `BetaFallbackState`. With a `bedrock.With...` or `vertex.With...` option, pass the middleware to `anthropic.NewClient` before that option.